Cowork in Claude Desktop is an Eligible Service under Anthropic's Business Associate Agreement (BAA) only when a HIPAA-ready Claude Enterprise plan has the HIPAA configuration applied to Claude Code (local mode) and Cowork (local mode). Without that configuration, Cowork can still use Covered Models (models such as Claude Fable 5 that require 30-day data retention), but it must not be used with protected health information (PHI). The BAA doesn't cover Cowork in the cloud, which isn't available while the configuration is applied.